The backend of a recipe site already runs its own lookup before calling Claude. Its developer wonders whether he must invent a fake tool call just to hand over the matching recipes in a form Claude can cite.

He doesn't need one. The Claude Messages API accepts `search_result` blocks, which wrap your text with a source and title for citation, in two positions: inside a tool result, or directly in a user message. Since his recipes are fetched in advance, the user message is the simpler place. In the Python SDK, that message looks like this:

```python
from anthropic.types import SearchResultBlockParam, TextBlockParam

message = {
    "role": "user",
    "content": [
        SearchResultBlockParam(
            type="search_result",
            source="https://example.com/lentil-soup",
            title="Lentil Soup",
            content=[TextBlockParam(type="text", text="Simmer for 25 minutes.")],
            citations={"enabled": True},
        ),
        TextBlockParam(type="text", text="How long does the soup cook?"),
    ],
}
```

If Claude later does the lookup through a custom tool, the same blocks can travel in the tool result.